**Cleanup ticket: we turned off an EFS bucket setting for a Google Cloud project. Safe to revoke the access we granted and delete the bucket?**

Not yet. Turning off a setting in Enterprise Frontier Safeguards (EFS, in beta on Google Cloud's Agent Platform) doesn't end Anthropic's need for the bucket, which is still required for the data already stored. Leave the Cloud Storage bucket working in Google Cloud, and leave the access you granted intact.

The rule is the same for Cloud KMS keys, and it holds whether you replace, remove or turn off the setting. To find the end date, retrieve the project's data controls and look for the `expires_at` time once the bucket shows up under `retired_buckets` (`retired_keys` for a key).